An endpoint admin at a university wants to be sure that staff don't drift back to the old sign-in after the move from Claude Enterprise to Claude Desktop on 3P, the mode where a third-party provider runs inference. So far she has only sent reminder emails. Her devices get their settings from a bootstrap server, and some run old app versions.

With MDM or a bootstrap server, she sets `deploymentMode` to `3p` in the managed profile that sets the provider or bootstrap keys. That key needs Claude Desktop 4.16336.0 or later. Until every device has updated, she also sets `disableDeploymentModeChooser` to `true` in the profile, and because she runs a bootstrap server, in the server's response as well. Neither key belongs on devices that use the Enterprise Admin Console.